To tidy stored chats, the developer of a data analysis notebook strips any content block the interface doesn't display, apart from thinking. After a streamed turn in which a second model took over from the first, the follow-up request is rejected.

The stripped block was the `fallback` block that server-side fallback adds at a handover. Server-side fallback is a Claude API beta (header `server-side-fallback-2026-07-01`) that retries a refused request on another model. The block's position matters: the API relies on it to validate the thinking around it. If a request carries thinking from both sides of the handover and the block is absent or relocated, the API rejects the request.

The cleanup code should hide the block in the interface while preserving it, in its original position, in the history it resends. After a mid-stream refusal, it should also omit `thinking` and `redacted_thinking` blocks that precede the last `fallback` block.